**`super().close()` comes first in a desktop driver**

`super().close()` is the first line of a `close()` override in a Python subclass of `BetaAbstractComputerToolset20260801`, the Claude SDK's beta computer toolset class. Calling it before releasing the desktop connection ensures no tool call is still using the desktop at shutdown. The constructor has a similar duty: it hands toolset options such as `confirm` and `configs` to the parent through `super().__init__(**options)`. Here `display` is your own desktop wrapper.

```python
class MyDesktop(BetaAbstractComputerToolset20260801):
    def __init__(self, display, **options):
        super().__init__(**options)
        self.display = display

    def close(self) -> None:
        super().close()
        self.display.close()
```